An engineer at a logistics company maintains a shipment-tracking assistant that calls Claude through Amazon Bedrock. A second team plans to run the same assistant through Microsoft Foundry, and finance asks whether declined requests need different accounting there.

They don't. The pricing rules for refusals and fallback on Claude Platform, which say when a declined request is billed and what a retry on another model adds, apply on every platform. They are stable on each of these:

- Claude API
- Amazon Bedrock
- Amazon Bedrock (bedrock-runtime)
- Claude Platform on AWS
- Claude Models on Google Cloud (Anthropic managed)
- Claude Models on Google Cloud (Google managed)
- Microsoft Foundry

The engineer can keep one test for whether a refusal is billed in both deployments: read `stop_details.category` and check whether the model produced output before it declined.